**Worked example: one conversation under discernment-nudge**

This hypothetical exchange shows how Anthropic's discernment-nudge skill instructs Claude to place its nudge, a set of 2-3 short follow-up questions tied to specifics in an answer. The skill is invoked before a substantive reply is finalized, and it permits the nudge at most once per conversation.

*Turn 1.* The user asks how many kilometers are in a mile. A unit conversion is a simple lookup, one of the categories the skill skips along with casual talk and creative work such as poems or brainstorming. No nudge.

*Turn 2.* The user asks for the difference between two kinds of retirement account. This is a comparison question in finance, but the user has not described their circumstances or asked what to do, so the educational exemption applies. No nudge.

*Turn 3.* The user mentions their age and asks which account to open and how much it might grow. Claude now gives a financial recommendation that depends on context it lacks, plus a projection not grounded in the user's full situation. Both are triggers. Although this is not the first turn, no nudge has been offered yet, so the skill calls for one here. Claude answers, then adds questions about the growth rate it assumed and the details the user left out.

*Turn 4.* The user asks for a timeline for paying down a loan. The estimate would qualify on its own, but the once-per-conversation rule keeps Claude silent. The skill's reasoning is that the user has already been invited to reflect, and repeating the invitation turns a light suggestion into nagging.